**Do I have to build retry logic for this? Claude asked for `make_folder` and `upload_file` together, I ran both concurrently, and the upload lost the race.**

Reporting the failure is enough. When you run a Claude Messages API batch of tool calls in parallel and one fails because its prerequisite hadn't completed, return that call's `tool_result` with `is_error: true` and the natural error message your tool produced:

```json
{
  "type": "tool_result",
  "tool_use_id": "toolu_02",
  "is_error": true,
  "content": "Folder does not exist."
}
```

Send it in the same user message as the successful `make_folder` result. Claude will reissue the failed call on the next turn. Concurrent execution is not an option for the computer use and browser use tools, whose batches must run sequentially.